The IT lead at a small school keeps an inventory of what each add-on can do before staff start using it. The admissions office wants to work with its online application forms from Claude, so she needs the exact names of the operations on offer.

The Cognito Forms plugin's page in the Claude marketplace lists ten tools:

```
get_document
get_entry
get_entry_views
get_file
get_form_schema
get_forms
manage_entry
provide_mcp_server_feedback
set_form_availability
get_entries_in_view
```

Seven of the ten names begin with `get_`. The other three are `manage_entry`, `provide_mcp_server_feedback` and `set_form_availability`. The listing gives the tool names without individual descriptions, but it describes the plugin as a whole: users can build a form from a description, query submissions, pull files and documents, and make entry changes as responses come in. She can copy the ten names into her inventory alongside that description.